"Read before write" is one of the ground rules in tres-invoice-bill-matching, the TRES Finance plugin skill for Claude Code that matches ledger transactions to ERP invoices and bills. The rule tells Claude always to fetch the current state of three things before it shows a change summary: the transaction, the invoice or bill, and the payment account. The skill gives its reasoning in one line: "Surprises are worse than slow."